**Can one credential cover telemetry from all our Claude Code sessions, including those that bypass our gateway connection?**

Use an **OTLP headers helper script**. Set it in the Enterprise Admin Console, then install it on each computer. The headers that the script produces go with the OpenTelemetry data from every Claude Code session, including sessions that don't use your organization's connection and so have no inference token to reuse.

If those headers include an `Authorization` header, it replaces the token that **Reuse the inference credential** would otherwise send. One limit applies: the script runs only on a computer that accepts your organization's commands, so other computers won't send its headers.